**Paste me the exact model IDs that Claude Platform's refusals and fallback feature supports. I need them for a config allowlist.**

There are twelve:

```text
claude-fable-5-2
claude-mythos-5-2
claude-fable-5-1
claude-mythos-5-1
claude-fable-5
claude-mythos-5
claude-opus-5-6
claude-opus-5-5
claude-opus-5
claude-sonnet-5-6
claude-sonnet-5-5
claude-haiku-5-5
```

That's three Fable, three Mythos, three Opus, two Sonnet, and one Haiku. The feature covers refusals, where a safety classifier declines a request and `stop_reason` is `refusal`, and fallback, where the same request goes to another model. Don't treat these IDs as the list of valid backup targets for server-side fallback (beta), which lets you name only permitted models.